**Q: I'm new to the data plugin and not sure what to type. What sort of requests does `/build-dashboard` take, and where does the data come from?**

The example requests for `/build-dashboard`, a command in the data plugin of Anthropic's knowledge-work-plugins repository, show three kinds of data source. One builds a monthly sales dashboard from an orders table, another builds a support-ticket dashboard from pasted CSV data, and the third builds a template SaaS executive dashboard with sample data.

```
/build-dashboard Monthly sales dashboard with revenue trend, top products, and regional breakdown. Data is in the orders table.
```

```
/build-dashboard Here's our support ticket data [pastes CSV]. Build a dashboard showing volume by priority, response time trends, and resolution rates.
```

```
/build-dashboard Create a template executive dashboard for a SaaS company showing MRR, churn, new customers, and NPS. Use sample data.
```